**How to repair an MCP server whose OAuth with Claude.ai broke after January 8, 2026**

These steps follow a draft deprecation announcement in Anthropic's anthropics/claude-ai-mcp GitHub repository. It concerns Model Context Protocol (MCP) servers and Claude.ai's removal, effective January 8, 2026, of a path-aware fallback for discovering authorization server metadata.

1. **Check whether the server is in the affected group.** The affected servers are those that relied on discovery at `/.well-known/oauth-authorization-server/{path}` rather than implementing Protected Resource Metadata (PRM), through which a server returns an `authorization_servers` value.

2. **Implement PRM.** Update the server so that it supports the standard OAuth discovery flow defined in the MCP Authorization specification dated 2025-11-25.

3. **Return the authorization server's path through PRM if it has one.** When PRM returns an `authorization_servers` value with a path, such as `https://auth.example.com/oauth/tenant42`, path-aware discovery works as expected, using the URL that PRM provides. The draft labels this arrangement as recommended.

4. **Review the authorization server metadata.** Confirm that the OAuth endpoints are correctly defined and that they can be discovered via PRM.

5. **Consult the reference code.** The draft names the MCP Python SDK, in the modelcontextprotocol/python-sdk repository, as the place to find the current discovery logic. The file is `src/mcp/client/auth/utils.py`.

6. **Ask for help if needed.** Anyone with questions about the change, or who needs assistance with migration, is asked to open an issue in anthropics/claude-ai-mcp.